A deployment bot written in TypeScript lets the Claude SDK run its tool loop on Claude Opus 5.6, with strict tool use (`strict: true`) and streaming. A log shows one release command executed with half its arguments.

A stream helper's final message can end with a `tool_use` block whose input is incomplete. Older SDK tool runners (beta), the helpers that execute tools automatically, can run that call, so the first fix is to update the SDK.

Current releases still have paths that run it. These are `generateToolResponse()` (`generate_tool_call_response()` is the snake-case form) and adding the turn with `pushMessages()` or `setMessagesParams()`. Before taking those paths, confirm that `stop_reason` is `tool_use` and that `message_stop` has arrived.

One more setting affects timing: with `runToolsEagerly` / `run_tools_eagerly`, a complete call can run before the stop.